A developer at a dental supply company wants sales staff to place calls and send text messages from an internal tool. Before relying on the Zoom plugin for Claude, found under `partner-built/zoom-plugin` in anthropics/knowledge-work-plugins, he wants to know whether its phone material draws on anything about outgoing calls and texts.

The Zoom Phone skill's source map, a file recording which Zoom documentation went into the skill, lists 12 processed pages:

```
call-data.md
call-handling.md
create-app.md
first-app.md
integrate-with-zoom-phone.md
migrate.md
outbound-call.md
outbound-sms.md
smart-embed-guide.md
smart-embed.md
start.md
webhook-migrate.md
```

Both of his needs appear there, in `outbound-call.md` and `outbound-sms.md`. The other ten pages deal with call data, call handling, creating an app, a first app, integrating with Zoom Phone, migration, webhook migration and getting started, with two pages on Smart Embed: the main page and a guide.